A backend developer runs a transcription service that only needs the first part of each Zoom call. Once her service has what it needs, she wants to end the live feed from her side in an orderly way.

The RTMS lifecycle flow document in the Zoom plugin (partner-built, in the anthropics/knowledge-work-plugins repository) describes an optional client-initiated graceful close for RTMS, Zoom's media streaming for meetings, webinars and sessions. The backend asks RTMS to terminate the stream by sending `STREAM_CLOSE_REQ`, message type 21, on that stream's signaling WebSocket:

```javascript
function closeStream(streamId) {
  const signalingWs = signalingConnections.get(streamId);
  if (!signalingWs) return;

  signalingWs.send(JSON.stringify({
    msg_type: 21, // STREAM_CLOSE_REQ
    rtms_stream_id: streamId
  }));
}
```

Here `signalingConnections` holds each stream's signaling socket by stream ID. After sending the request, her backend should expect a `STREAM_CLOSE_RESP`, and then normal socket teardown follows.